A corporate trainer wants a timeline of each Zoom workshop: when it was scheduled, when it ran, who came and went, and when slides went on screen. Each of those moments has a webhook event, a named trigger that Zoom reports to a subscribed endpoint. The webhooks reference in the partner-built Zoom plugin, from Anthropic's knowledge-work-plugins repository, lists nine meeting events.

Five follow the meeting's lifecycle: `meeting.created` fires when a meeting is scheduled, `meeting.updated` when its settings change, `meeting.deleted` when it is deleted, `meeting.started` when it begins and `meeting.ended` when it ends. Attendance comes from `meeting.participant_joined` and `meeting.participant_left`. Screen sharing has `meeting.sharing_started` and `meeting.sharing_ended`, for a screen share beginning and ending. To build the timeline, the trainer's developer puts these names in the subscription's `events` array.